**Eligible, client-side, restricted for Covered Models**

Three points answer the question of how Claude's shell command requests relate to zero data retention, often shortened to ZDR. First, the feature is eligible. Second, it is a client-side tool that runs in your environment, where your application executes the commands. Third, the eligibility is qualified, because restrictions apply to Covered Models. The Claude Platform feature these points describe is the bash tool, currently at version `bash_20250124`.